**Where does the Inference hooks check physically run? Browser extension, desktop agent, something else?**

On Anthropic's servers. The hook fires after a request has left the client and before the model runs, so there is no extension or agent to install and nothing to deploy on user devices. That placement is also why it treats every governed request the same way across all Claude products in your Claude Enterprise organization: each one is sent to your AI security server, the HTTPS service you or your vendor operate, for an allow or deny verdict.

File checks have a narrower reach. They are in beta and also run on Anthropic's servers, but they cover only some uploads on claude.ai.